A product counsel gets a forwarded headline from a nervous executive about a new privacy law somewhere. She suspects it has nothing to do with the company and doesn't want a ten-page memo just to say so.

The reg-gap-analysis skill in Anthropic's privacy-legal plugin, from the claude-for-legal repository, handles that case briefly. When a regulation doesn't apply, whether because of the wrong jurisdiction, because the company falls below the threshold, or because the law covers a different sector, the whole gap analysis becomes one line:

"Doesn't apply. Here's why: [reason]. No action needed."

Claude fills in the reason, so the line states which of those conditions rules the law out. There are no requirements to extract and nothing to remediate. The counsel still checks the reason herself, since the plugin's outputs are drafts for attorney review rather than legal conclusions.